`charts/mcp-tunnel`, Anthropic's Helm chart for MCP tunnels on Claude Platform, is published as an OCI artifact at `oci://us-docker.pkg.dev/anthropic-public-registry/charts/mcp-tunnel`. Installing it places the entire tunnel stack on a Kubernetes cluster as a single Deployment and attaches that Deployment to a tunnel. The feature is a research preview, so the chart is only useful after you have requested access at claude.com/form/mcp-tunnels.

```bash
helm install mcp-tunnel \
  oci://us-docker.pkg.dev/anthropic-public-registry/charts/mcp-tunnel \
  --version 2.1.0 \
  --namespace mcp-tunnel --create-namespace \
  -f values.yaml
```